**Questions and answers about the Small Business plugin's call-list skill**

*What does it produce?*
The `call-list` skill, found in Anthropic's anthropics/knowledge-work-plugins repository on GitHub, builds a small business owner's call list for the day. That covers a ranking of the top five leads most worth calling, talking points drawn from email history, calendar blocks and drafted follow-up messages.

*Does it score leads itself?*
No. It tells Claude to run the `lead-triage` skill's workflow and not to rebuild it. The HubSpot field list, four-dimension scoring model, note-body urgency fetch, flat-score guard and enrichment leg all belong to `lead-triage`.

*Where do talking points come from?*
For each lead that survives triage, the skill pulls email threads from Mail, taking the last 3 emails per contact.

*Which outage ends the run?*
An unreachable HubSpot stops the skill, since lead scoring requires CRM data, and the owner is told. Without Mail, calendar blocking still runs and the output notes "Mail not connected — email context and follow-up drafts skipped". Without Google Calendar, blocking is skipped and noted.

*Is there something to print?*
Yes, a CALL SHEET artifact in the house style (`../../shared/artifact-style.md`). Its print-friendly rows, one per lead, hold the call goal, two or three short talking points and a blank line for the outcome. Stat tiles and charts are excluded because it is a work sheet.

*Does the sheet replace the chat response?*
It never does. The chat still shows the ranked list with talk tracks first, proposed calendar blocks for confirmation second, and follow-up drafts last.